A procurement specialist wants to paste legal's analysis of a supplier's confidentiality agreement into a company-wide list, assuming the "privileged" label at the top will keep it protected.

The nda-review skill in Anthropic's `commercial-legal` plugin warns against exactly this. A company-wide list is among the destinations it says waive the protection, and a header does not protect output in such a place. When the destination looks outside the privilege circle, the skill tells Claude to flag it and offer three choices: (a) the privileged version for legal only, (b) a sanitized version for the broader channel, or (c) both.

Claude is instructed not to silently apply a privileged header and then help paste the output somewhere the header won't protect it. The specialist can take option (c), with the sanitized version going to the list and the privileged one staying with legal.